**Files row contents in a project merge**

The **Files** row on a project's page, available in Claude Desktop on third-party (3P) version 20.3155.0 or later, is where you add files to a project yourself. When you merge an imported duplicate project into an existing one with **Merge into existing** on 20.3155.0 or later, the folder holding the files you added to the duplicate under **Files** moves to the existing project. This differs from the files the import itself brought, which stay in the duplicate's folder.